# Troubleshooting Code sessions after the November 2026 Claude Desktop updates

**A Windows session uses PowerShell where it used Git Bash.**
Claude Desktop v4.23118.1 (2026-11-09) changed how Claude Code locates the programs that it starts itself on Windows, git among them. It stopped finding them through network (UNC) PATH entries, relative PATH entries, or a link that leads to a network share. When Git can be found only in one of those ways, sessions fall to PowerShell. Check how the PATH entry for Git is written and where it points.

**A skill kept in a subfolder never loads.**
Check whether Claude Code's sandbox is on. As of v4.23118.1, skills in a subfolder's `.claude/skills` folder no longer load during a session while the sandbox is on. Start the session in that subfolder to use them.

**Claude reads a Terminal tab but will not type in it.**
This applies to local Code sessions on macOS and Linux in third-party (3P) deployments. Version 4.23118.0 (2026-11-05) stopped Claude from opening or typing in Terminal panel tabs where the organization's configuration sets `allowedWorkspaceFolders`, or leaves `coworkEgressAllowedHosts` unset or without `*`. Claude can still read the tabs, and you can use the panel as before.

**The Minimize button is missing.**
Version 4.23118.0 added Minimize to the Terminal, Browser and iOS Simulator panes, but at release it was not yet in third-party deployments. Where it is present, a minimized pane becomes a small live view in a corner of the chat, or in the session rail when the rail is shown. Moving and resizing work only in the corner position.